Enterprise Frontier Safeguards, abbreviated EFS, is an Anthropic offering that was announced in the Claude changelog on September 1, 2026. On that date Anthropic said that eligible enterprises could now request access to it. EFS itself was not yet available at the announcement: the rollout was set to start later that fall. The changelog entry carried the title "Enterprise Frontier Safeguards announced".